**To save money we'd start tasks on Claude Fable 5.2 and hand the later turns to Claude Opus 5.5. Any catch?**

There is one: Claude Opus 5.5 can't read Claude Fable 5.2's thinking blocks. After the handoff, the conversation still has its text and tool calls, but the remaining turns run without Fable 5.2's reasoning. The API drops those blocks before the model receives them, the request succeeds, and you aren't billed for the dropped blocks. Expect the first turn after the switch to cost more and take longer.

Going the other way loses nothing of the reasoning. Claude Fable 5.2 reads Opus 5.5's thinking blocks, so a conversation moved from `claude-opus-5-5` onto `claude-fable-5-2` keeps it.